**Q: For remote approvals on my Claude Code channel, can I make up my own reference code, or have the user read the ID off the terminal?**

Neither works. When Claude Code relays a tool-approval prompt to a channel server, it issues a `request_id`, and it accepts only a verdict carrying an ID it issued. The local terminal dialog doesn't display that ID, so your server's outbound handler is the only way to learn it. Include it in the prompt you send so the user can echo it in the reply. The ID is five lowercase letters from `a`-`z` without `l`, so it never reads as `1` or `I` when typed on a phone.

Channels are in research preview; Team and Enterprise organizations must enable them explicitly.